**Splitting rules from reference, and running checks in parallel, in Claude Code**

A short standing rule such as "follow our API conventions" needs to be present in every session, while the complete API style guide only has to load when it is needed. Putting the rule in CLAUDE.md and the guide in a skill gives the CLAUDE.md + Skills pattern. Separately, you might want one command, say `/audit`, to launch style, performance, and security checks that run in parallel, each working in isolated context. Claude Code supports that with a skill that spawns the workers, which is the Skill + Subagent pattern.